**Advisory and enforced limits in the Claude Messages API**

A limit on a model can work in two ways. An *enforced* limit is applied by the API whatever the model is doing. An *advisory* limit is information the model uses to plan. The Messages API has one of each for tokens.

`max_tokens` is enforced, and its scope is a single request. When generation reaches it, the response is truncated and reports `stop_reason: "max_tokens"`.

`task_budget`, set inside `output_config`, is advisory, and its scope is the entire agentic loop, which can involve many requests. It is in beta on select models, including Claude Opus 5.6 and Claude Sonnet 5.6, under the header `task-budgets-2026-03-13`. These models watch a countdown and aim to finish gracefully, but they might occasionally overspend when interrupting an action would cause more disruption than seeing it through. A budget by itself therefore guarantees neither cost nor latency.

Since the two values measure different spans, they are independent. A 300,000-token budget with `max_tokens` of 32,000 is valid, and so is a 40,000-token budget with `max_tokens` of 128,000. Neither has to sit at or below the other.

A developer who needs a hard cap uses both. The budget is the target Claude paces against, and a reasonable `max_tokens` is the absolute ceiling that stops runaway generation.

The effort parameter is a third control with a separate job. It determines how thoroughly Claude reasons about each step, which is depth. The task budget determines how much work fits into the whole loop, which is breadth. An agent that reasons too lightly per step calls for an effort change, and one that does too much or too little overall calls for a budget change.